Claude Sonnet 5 at low effort, acting as the executor (the model carrying out the task), scored 23 points higher with an advisor model than without one on DeepSWE. That benchmark has 113 original long-horizon coding tasks in five languages, with program-based verifiers. Anthropic ran each pairing twice on August 7, 2026, metering advisor tokens per request. The consultations went through a client-side advisor loop, not Claude Platform's advisor tool, although the accounting was identical.